**`NODE_USE_ENV_PROXY=1` in the Claude Code sandbox**

`NODE_USE_ENV_PROXY=1` is the environment setting that Claude is told to retry with when Node's `fetch` or `https` can't reach an allowed host inside the Claude Code sandbox. Claude Code 2.1.352 (December 17, 2026) added this guidance for the macOS and Linux sandbox, and in the same release sandbox auto-allow started accepting it.

```
NODE_USE_ENV_PROXY=1
```